A general counsel at a software company has bought three small firms over the years and is now selling a business unit. Asked during setup whether he works on the buying or selling side, he worries that one answer will be wrong for half his deals.

In the corporate-legal plugin from Anthropic's claude-for-legal repository, that question in the cold-start interview's M&A module sets only the house default. The skill's reasoning is that most companies have experienced both sides over time. The actual side of a live deal is captured per deal with the `--new-deal` flag:

```
/corporate-legal:cold-start-interview --new-deal
```

The same deal posture questions ask whether the company is a serial acquirer with a standard playbook or designs each deal from scratch, and who runs deals: corp dev, legal, outside counsel as lead, or a mix.